A database administrator at a logistics company is creating a table to hold a copy of her Claude organization's roles. Her draft uses an integer column as the key, and she checks whether the incoming values will fit.

They will not. In the List Compliance Roles endpoint of the Claude Compliance API, `GET /v1/compliance/organizations/{org_uuid}/roles`, each role in the `data` array carries an `id` that is a string. It is the role identifier, in a form called a tagged ID, as in this example value:

```json
{
  "id": "rbac_role_01SGBg3kEnZrdsVR2QmyJbvD",
  "name": "Organization Admin"
}
```

The snippet shows two of the role's five fields. She changes the key to a text column, stores `id` exactly as returned, and keeps the readable label from `name` in a separate column.